**Q: How do I stop subagents from spawning more subagents in Claude Code?**

Set `CLAUDE_CODE_MAX_SUBAGENT_SPAWN_DEPTH` to `1`, which turns nesting off:

```bash
export CLAUDE_CODE_MAX_SUBAGENT_SPAWN_DEPTH=1
claude
```

The variable counts the subagent layers allowed below the main conversation. Its default is 3, meaning subagents can spawn subagents of their own, but one sitting at the third layer can't spawn any further. (In v2.1.217 and v2.1.218 the default was 1.)

You can move the limit up or down, though you can't remove it: Claude Code accepts only a positive whole number in plain digits and ignores anything else. The variable requires Claude Code v2.1.217 or later.